Claude's in-line visualizations were illustrated with two examples when Anthropic announced them on March 12, 2026. In the first, a user asks Claude how compound interest works and gets a curve to play around with. In the second, a user asks about the periodic table, and Claude builds an interactive visualization in which the user can click around for more details.